**Intake interview: questions for a product team before classifying a Claude feature**

Use this script when a team asks whether its Claude Platform feature is a promptable or a non-promptable offering. Every question concerns the end customer, meaning the person who uses the finished product.

**1. "Does the customer describe a request, or just do something?"**
Some typical non-promptable offerings start from an action. Browsing a catalog brings up descriptions written from the developer's product data. Submitting a transaction yields an expense category from the developer's list. Making a purchase gets "Approved" or "declined" from a fraud check.

**2. "If they type freely, what comes back?"**
Free wording alone does not decide the class. A retail shopping assistant that replies with matching catalog listings is non-promptable because its output is limited. So is travel search that replies with hotels or flights from the developer's inventory.

**3. "Is anything shown next to the listings?"**
When a shopping assistant adds Claude's unrestricted replies alongside the catalog results, record it as promptable.

**4. "What does the support assistant do with an off-topic request?"**
The non-promptable version draws only on the developer's help content and declines the rest. One that will also write code or an essay for the customer is promptable.

**5. "For an assistant over one field or company data, are all three limits in place?"**
Ask about each separately:
- Are answers drawn solely from sources the developer controls?
- Is each reply checked against those sources?
- Is everything else declined?

Only three yes answers make a domain or company-data assistant non-promptable.